An endpoint engineer at a publishing house drafts a script to hand Claude Desktop the Box secret. Her draft prints a friendly "Fetching secret…" line first, and she plans to email it to staff so they can save it in their home folders.

Both ideas break the rules for the client secret helper script, the script through which each device supplies the Box OAuth client's secret when Claude Desktop on third-party inference is configured in the Enterprise Admin Console. Its stdout must contain this JSON object and nothing else:

```json
{"clientSecret": "…"}
```

The status line therefore has to come out. The script is also needed on every device, and it should arrive through the company's device management, placed in a folder that only administrators can change.